When Claude is down, or working far worse than it should, for everyone or for most people, the cause is a real technical problem in Anthropic's systems. High demand on a system that is otherwise running normally is a separate case, called a capacity constraint. The technical disruption that affects all or most Claude users is called a service incident.